A CMEK workspace on Claude Platform, meaning one with a customer-managed encryption key attached, keeps data retention on; you can't turn retention off for it after the key is in place. Returning to a workspace that doesn't retain data takes two steps. First, create a new workspace. Second, move your traffic from the keyed workspace over to the new one.